For everyday document work with Claude in PowerPoint, Excel, Word or PDF, there is no need to author a Skill from scratch, since Anthropic already supplies one for each of these formats. They can be reached through the Claude API, through claude.ai, and through some, though not necessarily all, cloud platforms. Anthropic's name for this set is pre-built Agent Skills.